**Q: What's the point of registering a bucket that doesn't exist yet? Seems backwards.**

Registration comes first because it tells Anthropic which Google Cloud Storage bucket you plan to use, and the Claude Console uses that to fill in your Terraform commands. This is the Admin API route for customer-owned storage in Enterprise Frontier Safeguards (beta).

The request creates an External Storage, which is Anthropic's record of your bucket and not the bucket itself. In the Claude Console, the same record is called a storage destination. Nothing is created in Google Cloud at this point. The real bucket appears when you download the Terraform file, `customer-bucket-setup-gcs.tf`, from the Claude Console and apply it.